Fully qualified names are the general fix for short, dot-free names of outside hosts on Docker Compose when self-hosted Claude Managed Agents moves on from 0.17.0 or earlier. Three places are exceptions: an `issuer_url`, a vault credential, and a URL in use by an existing session. There a name like `proxy` also quits resolving, yet changing it isn't an option because tokens and credentials rely on it. Supply its address to the `cma-server` service, and to a `cma-egress` service if one exists, through `extra_hosts` in `docker-compose.yml`.